# Choosing a credential for Claude Desktop on 3P with the Claude API

Claude Desktop on 3P (the app configured for third-party inference) can send requests straight to Anthropic's Claude API instead of a Claude deployment hosted by a cloud provider. An administrator selects this by setting `inferenceProvider` to `anthropic`.

**First decision: is this the right provider?** With `anthropic`, inference traffic goes to Anthropic's API endpoints and doesn't stay within your cloud provider. The data-residency and compliance statements published for Claude Desktop on 3P do not apply to this option.

**Second decision: how do users authenticate?** Three credentials are available.

| Situation | Credential | What to set |
|---|---|---|
| Each user should sign in personally | Claude Console sign-in | Neither a static key nor a helper |
| You want to supply a key in the managed configuration | Static API key | `inferenceAnthropicApiKey` |
| Static keys aren't permitted | Credential helper | `inferenceCredentialHelper` |

*Claude Console sign-in* is what users get when you configure neither of the other two. On first launch each person sees **Sign in with Claude Console**. The app opens the browser, the person signs in and picks a Claude Console (API) organization, and that organization is billed for the usage.

*A static key* goes in `inferenceAnthropicApiKey`, a string setting that has existed since Claude Desktop 1.8089.0. It carries a risk: the key ends up on every device, and any API key of a Console workspace can access the files uploaded to that workspace. Create the key in a workspace that serves no other purpose.

*A credential helper* is an executable that fetches a short-lived credential at runtime. Point `inferenceCredentialHelper` at it when static keys are ruled out.